`/legal-builder-hub:registry-browser` is a command of the legal-builder-hub plugin in Anthropic's anthropics/claude-for-legal repository. It browses community legal skills, which lets a user see what other practitioners have built for their practice area. The same command has a second job: it is how a user adds registries, meaning sources of community skills, beyond the one that the plugin watches by default.

```
/legal-builder-hub:registry-browser
```